Every Friday, a volunteer at a community theater searches through a dozen folders to find the cue sheets that the stage-management agent wrote. She would like them all in one spot.

For self-hosted sandboxes in Claude Managed Agents (beta, on the Claude API and Claude Platform on AWS), the fix goes in the agent's system prompt: state the full path of a single directory for final deliverables. The file tools of the worker, the process that runs tools on your host, must be able to write to it.

Two kinds of location qualify. One is inside the working directory, such as `/workspace/outputs` when the working directory is `/workspace`. The other is any outside path, such as `/data/cuesheets`, which is possible only with an SDK worker and only after adding that directory to `allowed_roots` in Python, `allowedRoots` in TypeScript, or `AllowedRoots` in Go.